# Briefing: Anthropic's article "Long context prompting for Claude 2.1"

**Publication.** Anthropic published "Long context prompting for Claude 2.1" on December 6, 2023, shortly after launching the model.

**The model as Anthropic described it.** The article called Claude 2.1 Anthropic's state-of-the-art model. Its context window, meaning the amount of text the model can take in at once, held 200K tokens, which Anthropic equated to around 500 pages of information. The company cautioned that using a window of this size effectively required some careful prompting.

**Main findings.** The article made three points:

1. Claude 2.1 recalled information very well across all 200,000 tokens of its context window.
2. Claude 2.1 could be reluctant to answer a question that rested on one individual sentence in a document, particularly a sentence that had been injected or was out of place.
3. A minor edit to the prompt removed that reluctance.

**Training background.** According to Anthropic, Claude 2.1 learned from large amounts of feedback on long document tasks that users find valuable. Summarizing an S-1 length document was the example given. The data included real tasks performed on real documents, and the model was trained to make fewer mistakes and to avoid expressing unsupported claims.

**Reported gains over Claude 2.0.** Anthropic credited this training on real-world, complex retrieval tasks for two results. Claude 2.1 showed a 30% reduction in incorrect answers compared with Claude 2.0. It also had a 3-4x lower rate of mistakenly stating that a document supports a claim when the document does not.